"Who Creates the Session?" is a point of confusion named in the Zoom plugin's cobrowse-sdk troubleshooting guide. The symptom is that a developer has built an "agent creates session" endpoint, yet the customer flow appears to be what starts the share and generates the PIN. According to the guide, the customer's start/share action in a Zoom CoBrowse SDK integration creates the shareable context, the PIN/session, and the agent then joins using that PIN/session info.